**Q: There's a file in my project that Claude Code must never read. Auto mode screens actions already, so can I count on that as a hard boundary?**

Not as a hard boundary. Auto mode, which lets commands run without you approving each one, uses a classifier, and that classifier is the non-deterministic control over what Claude Code can touch. It already blocks dramatic actions like a production deploy or a force push over someone's work, but no default can know that one particular file in your project is off limits.

The deterministic controls for what Claude Code can touch are deny rules and managed settings. You configure them, and Claude Code applies them instead of leaving the decision to the model's judgment.